# Questions and Answers: Who Hosts a Zoom Video SDK Session?

These answers follow the Video SDK authorization reference in the partner-built Zoom plugin for Claude. They concern `role_type`, the claim in a user's JWT (JSON Web Token) where 1 means host and 0 means participant.

**Does an app call `makeHost()` or `makeManager()` to assign hosts?**
The reference says those calls are not needed. Host and co-host status comes entirely from `role_type` in the JWT, and runtime API calls do not determine it.

**How can a bot create and manage a session?**
It can follow the "Bot as Host" pattern. The bot joins with `role_type: 1`, becomes host and creates the session. A user then joins with `role_type: 1` and becomes co-host. Another user who joins with `role_type: 0` is a participant. The reference illustrates the three tokens this way:

```javascript
// JWT generation examples
generateJWT(key, secret, sessionName, 1, 'SessionBot');    // Bot: host
generateJWT(key, secret, sessionName, 1, 'Advisor');       // Advisor: co-host
generateJWT(key, secret, sessionName, 0, 'Customer');      // Customer: participant
```

**Why do all three calls pass the same `sessionName`?**
The session name is the token's `tpc` (topic) claim, which can be any string the developer picks. Users who join with the same value join the same session.

**What happens after the bot leaves?**
The co-host, `'Advisor'` in the code above, remains co-host and can end the session.

**What problem does the pattern address?**
According to the reference, it avoids race conditions from runtime host assignment.